Allowing writes only to the project folder seemed enough to a DevOps lead at a robotics startup, who also opened a single network rule for the company's gateway. His sandbox belongs to the corporate launcher that starts Claude Code for Code sessions in Claude Desktop on 3P on macOS, and it is missing several required entries.

On top of Apple's `bsd.sb` profile and `process-fork`, the launcher's sandbox must permit writes to at least the project folder, `~/.claude`, `~/.claude.json` together with its `.lock` and `.tmp.*` files, `$TMPDIR`, `/private/tmp/claude-<uid>/`, and `/private/tmp/claude-*-cwd`.

Connections need two entries. One is the gateway itself. The other is `/private/var/run/mDNSResponder`, which is used to look up the gateway's name. These grants extend to the commands that Claude runs, because a `sandbox-exec` profile gives them the same access as Claude Code.